**The app is registered: what comes next?**

Sofia, a solo developer, has just registered her own GitHub App so that Claude can commit and comment in her repository while inference runs through her cloud account. The app exists, but nothing connects it to her workflow yet.

For the Claude Code GitHub Action to use a custom GitHub App, three follow-up steps are needed after registration:

1. Generate a private key and keep the `.pem` file that downloads.
2. Note the App ID shown on the app's settings page.
3. Install the app on the repository where the action runs.

Sofia then adds two repository secrets: `APP_ID` holds the App ID, and `APP_PRIVATE_KEY` holds the contents of the `.pem` file. They sit alongside the secrets for her cloud provider, whether that is Amazon Bedrock, Google Cloud's Agent Platform or Microsoft Foundry.